**Memory tool: files that outlast a session**

The Claude API memory tool gives Claude a directory of memory files that persist between sessions. Claude can create a file, read it, update it and delete it, which lets information stored in one conversation be retrieved in another. A coding assistant, for example, could record a project's naming conventions and look them up in a later conversation. One category of content is off limits: API keys, passwords, tokens and other secrets must never be stored in memory files.